**I'm pretty new to Terraform. I'd like to list only the Claude agents that were made during a certain window of time. Can the Anthropic provider do that, and are the endpoints of the window counted?**

It can. The `anthropic_beta_agents` data source in the Anthropic Terraform provider (public beta) has two optional String arguments that filter on creation time. `created_at_gte` returns agents created at or after the time you give, and `created_at_lte` returns agents created at or before it. Both bounds are inclusive, so an agent created exactly at either boundary time is included.

```hcl
data "anthropic_beta_agents" "window" {
  created_at_gte = var.window_start
  created_at_lte = var.window_end
}
```

Because each argument is optional, you can also supply just one of them.